When an AI system must find Zoom tools on its own and call them dynamically, the recommended skill is `zoom-mcp`. Backend jobs that have to be deterministic, with strict retries and explicit control over endpoints, point instead to `zoom-rest-api`. Some designs need stable API automation alongside AI-driven retrieval and assistance, and for those the two skills are combined. This advice is given in the Zoom plugin's AI Companion Integration guide, in Anthropic's `knowledge-work-plugins` repository.